**Giving Claude a screen to work on**

Before Claude can request a screenshot or a click through the Claude API, your application needs a screen on which those actions happen. Two routes provide one: attach to an existing display, or start a virtual one. X Virtual Framebuffer, known as Xvfb, is the typical technology for this job, and comparable tools also work. The display you end up with is the computing environment for the computer use tool, `computer_toolset_20260801`, and preparing it precedes writing action handlers and the agent loop.